**`output_config.effort` and `max_tokens` when replacing `between_tools`**

`output_config.effort` sets how much Claude Opus 5.6 thinks, and `max_tokens` must leave room for that thinking. Both matter when a Claude Sonnet 5.5 Messages API request that uses `between_tools` (no up-front thinking) moves over: choose a lower effort for less thinking and increase the limit.

Claude Sonnet 5.5:

```json
{
  "model": "claude-sonnet-5-5",
  "max_tokens": 4096,
  "thinking": { "type": "between_tools" },
  "messages": [{ "role": "user", "content": "..." }]
}
```

Claude Opus 5.6:

```json
{
  "model": "claude-opus-5-6",
  "max_tokens": 16000,
  "output_config": { "effort": "low" },
  "messages": [{ "role": "user", "content": "..." }]
}
```